**Two lookups to make before calling Claude**

*New to this. Before my app sends a long document to Claude, I'd like to know how large it is in the units Claude counts, and which models I could even send it to. Do I estimate and guess?*

The Claude API answers both questions with endpoints. The units are tokens, and the Token Counting API at `POST /v1/messages/count_tokens` counts them for a message before you send it, which helps you manage costs and rate limits. The Models API at `GET /v1/models` lists the available Claude models along with their details:

```bash
curl https://api.anthropic.com/v1/models \
  -H "Authorization: Bearer <token>" \
  -H "anthropic-version: 2026-10-21" \
  -H "content-type: application/json"
```

Substitute an access token or a Developer API key for `<token>`.